**`file.size_bytes` and `file.sha256` on an eligibility list version**

`file.size_bytes` and `file.sha256` are values on a version of an eligibility list in the Claude API, and they serve to verify a download. After fetching the version's file with the beta Download Eligibility List endpoint (`GET /v1/user_profiles/eligibility_lists/{eligibility_list_id}/content`, open only to platforms Anthropic has approved), the caller compares the copy's length with `file.size_bytes` and its SHA-256 hash with `file.sha256`. A mismatch on either one means the file should be downloaded again.